A loop that drops old turns, rewrites `system` or rearranges `tools` before its next Claude API call is changing content it already sent. Developers may come across this when caching isn't working or when they suspect that their code modifies earlier turns. If reading the loop shows no such change, that is the finding to report. Where one does turn up, the `/claude-api` skill has a subcommand for it: `/claude-api preserved-thinking-migration`.